**Q: Android, Zoom Video SDK. Where does the session token come from?**

In the Android architecture laid out by the Video SDK skill of the partner-built Zoom plugin (in Anthropic's knowledge-work-plugins repository), the token path is a chain of three links. The app's Session ViewModel/Controller calls a Token API. The Token API passes the work to a server-side JWT signer, the component that signs the JSON Web Token. The signer in turn uses the Video SDK app credentials. The Android app's part in this chain is the first link only, the call from the controller to the Token API. The credentials are reached through the signer, and the signer runs on the server.